An extraction pipeline that once forced a tool call to receive well-formed fields needs a different approach on Claude Fable 5.2, which doesn't support forced tool use. The first thing to establish is whether the organization uses customer-managed encryption keys. If it does, Claude Fable 5.2 and Claude Mythos 5.2 offer no structured outputs, so omit `strict` and check tool input in application code. Otherwise, schema-valid JSON comes from JSON outputs, or from `tool_choice: {"type": "auto"}` combined with `strict: true`, known as strict tool use.